**Questions and Answers for Legal Aid and Defense Teams on Claude for Legal**

*What is in the gallery?* Anthropic's legal gallery, introduced October 28, 2026, holds artifacts, meaning interactive tools such as trackers and dashboards that teams can use and share in Claude. Tasks covered include reviewing a stack of contracts, tracking regulatory changes, and taking in legal requests from the business. Nine artifacts address access to justice.

*Who built those nine?* Five were built by nonprofit and public interest organizations that received Claude credits from Anthropic: two by Rising for Justice and one each by Zealous, Mobile Pathways, and The Access Project.

*Which tools are tied to one jurisdiction?* Criminal Charge Reality Check from Zealous is New York only. It takes a criminal charge and shows defense teams the sentencing range, public data on how such cases usually end, and standard playbooks for release. Both Rising for Justice tools are based on D.C. law.

*How do the two record tools differ?* Record-Sealing Screener, from Rising for Justice, helps attorneys assess whether a client's criminal record is eligible for sealing and rests on D.C. law. Record Clearance, from The Access Project, helps legal aid teams determine whether a record can be cleared under their state's rules.

*Is there anything for housing or immigration?* Rent Ledger Reviewer, the other Rising for Justice tool, helps attorneys find errors in a landlord's rent ledger when preparing an eviction case. Immigration Papers Reader from Mobile Pathways gives a plain-language first read of key dates and missing documents in a client's immigration paperwork.

*Where can builders learn from peers?* Anthropic announced the same day that it was launching the Legal Ambassadors Program, a community with a waitlist where legal professionals who build with Claude share work and learn from each other.